An amateur astronomy club's laptop runs a Python script that compares observation notes by meaning. The client library on it was installed long ago, nobody remembers which release it is, and the volunteer developer has just created a new credential in MongoDB Atlas.

The library is `voyageai`, the official Python package for Voyage AI, a provider of embeddings (vectors that represent text) that fills a gap for Claude developers, as Anthropic has no embedding model. A model API key from MongoDB Atlas requires version 0.3.7 or later of the package, so an earlier release on the laptop can't be used with the new key. A single command covers both a first install and an upgrade:

```bash
pip install -U voyageai
```

After that, the volunteer creates a client with `voyageai.Client()` and embeds the notes with a model such as `voyage-4`.